**`Operation aborted` and related Agent SDK messages**

`Operation aborted`, `Claude Code process aborted by user` and `Prompt stream failed; closing stdin` are three messages that the Claude Agent SDK classes as streaming input problems. A fourth symptom in the same category carries no message at all: in Python, a `query()` loop can stop without raising an exception before every message has been answered. In all four cases, streaming input is the area to troubleshoot.